**What will each question look like when the code-modernization plugin asks me to review a business rule?**

The `modernize-review` command tells Claude to use the AskUserQuestion tool, a pop-up in Claude Code, and never chat text. Each call covers up to four rules, with one question per rule. The rule's id, such as `RULE-004`, is the header. The question itself holds:

- the rule's title;
- its plain-English statement;
- its Given/When/Then in one line;
- the cited lines of code, as `file:line`;
- the suspected defect or SME (subject-matter expert) question, if the rule has one.

Below that come three options: **Right**, **Wrong, or not wanted** and **Not sure**.